**Q: What stops a bad actor from climbing the MCP contributor ranks and grabbing privileges? Are there security safeguards in the ladder itself?**

There are four. SEP-2148, "MCP Contributor Ladder" (created 2026-01-15, status Final), which defines roles and advancement in the Model Context Protocol project, addresses security through these measures:

1. Privilege escalation is graduated, with timeline requirements.
2. Members are required to use two-factor authentication.
3. Sponsorship comes from multiple organizations, which prevents capture.
4. Maintainers have a security onboarding requirement.

The timelines matter because security risks increase with rapid privilege escalation, and skipping a minimum requires explicit Core Maintainer approval with documented rationale. These safeguards reflect the design as accepted, and the SEP does not track later changes.